**A character check for pasted key values**

Before a customer's key value goes into an Admin API registration for Enterprise Frontier Safeguards (EFS) on Claude Platform, test it against a short allowlist. In Python:

```python
import re

def is_acceptable(value):
    return re.fullmatch(r"[A-Za-z0-9:/._-]+", value) is not None

is_acceptable("@.env")  # False
```

The pattern permits letters, digits, `:`, `/`, `.`, `-` and `_`, and nothing else. It rejects `@.env`, which would otherwise be read as a file name, with that file's contents sent, by the `ant` CLI.